**Is there a Qase plugin for Claude?**

Yes. Qase Test Management is a plugin listed on the Claude marketplace, at claude.com/marketplace/plugins/qase-test-management. The listing page carries an "Add to Claude" link, which is how the plugin is offered for use with Claude. In the listing's own words, the plugin is a "Comprehensive integration with the Qase Test Management Platform." That description is the listing's claim about the plugin. To find it, look for the name Qase Test Management on the marketplace, or go straight to that address.